Token Efficiency Audit is a plugin listed in the Claude marketplace on claude.com. According to its listing, the plugin audits token usage and also optimizes it. The listing names four areas that this work covers: skills, scheduled tasks, plugins and MCP connectors. The plugin's marketplace page carries an "Add to Claude" button.